**Q: We switched from Claude Sonnet 4.6 to Claude Opus 4.7 and token counts went up on identical prompts. Is something broken?**

An increase is expected, because the two models use different tokenizers (the component that splits text into tokens). Claude 4.7 and later models, along with Claude Mythos Preview, use a newer tokenizer that produces approximately 30% more tokens for the same text. It also contributes to their improved performance on a wide range of tasks. Claude Sonnet 4.6 and earlier models use the previous tokenizer.

The 30% figure is approximate, and the exact increase depends on your content and workload shape. Text that measured 10,000 tokens on Sonnet 4.6 would be roughly 13,000 on Opus 4.7. Claude API pricing is per token, so include that growth in cost estimates.